**Connecting Cursor to a Slack workspace by hand**

A Cursor user who wants Slack access without the Add to Cursor button can set it up manually. The shortcut `Cmd+,` on macOS or `Ctrl+,` on Windows/Linux opens the settings, as does the menu path Cursor → Settings → Cursor Settings. Server configurations live in the MCP tab, where the Slack entry is added and saved. A connect button then shows up, and clicking it authenticates the user into Slack. These steps set up the remote Slack MCP server described in the Slack plugin's README.